Who manages the offering, Google or Anthropic? Answering that settles the TypeScript dependency for Claude Models on Google Cloud. If Anthropic manages it, install `@anthropic-ai/google-cloud-sdk` and identify the workspace, either with the `workspaceId` constructor option or with an environment variable:

```bash
npm install @anthropic-ai/google-cloud-sdk
export ANTHROPIC_GOOGLE_CLOUD_WORKSPACE_ID="<your workspace ID>"
```

The client in that package is `AnthropicGoogleCloud`, which is in beta. If Google manages it, run `npm install @anthropic-ai/vertex-sdk` instead, and the client to construct is `AnthropicVertex`.